**Memo to a new teammate: how our policy assistant shows its sources**

Welcome aboard. You will maintain the part of our employee handbook assistant that displays sources, so here is how it rests on the citations feature of the Claude API.

We chose the feature because people asking about vacation or travel rules want to see the wording behind an answer. Citations return the exact supporting passages, which lets us trace each claim to its origin and surface it on screen.

Picture each call as three steps. Our code supplies the handbook files, which may be PDF, plain text or custom content documents, with citations enabled. The API divides them into chunks, the smallest citable units. Claude then answers with citations pointing to specific locations.

On the sending side, remember one rule: `citations.enabled=true` goes on every document block. It is all or nothing, because a request cannot mix enabled and non-enabled documents. Also expect no citations to the office floor plan or any other picture, as only text can be cited.

On the receiving side, do not assume a single block of prose. The answer might arrive as several text blocks, and any of them can pair a claim with a list of citations. A citation identifies its file through a document index, counted from 0 across all documents in the original request, so index 2 is the third document that we sent.

You may wonder whether a citation could point at a location that does not exist. It cannot. The API parses citations into defined response formats and extracts the quoted passage, `cited_text`, directly, which guarantees valid pointers to the documents that we provided.